Not every Claude Tag conversation has its identity-token subject (`sub`) on view in the console. Slack Connect channels, group DMs and direct messages from members who have no Claude account are among the cases with none shown, and an older thread may send a different subject from the one on the channel's page. An engineer writing a Federated agent access rule for these should take the subject from the tokens that arrive or from the cloud provider's logs. Before it goes into the rule, it must be checked to start with the organization's **Subject prefix**.